# Questions and answers: the handoff from intake to quote-build

In the Claude for Manufacturing plugin, `customer-inquiry-intake` extracts a request for quote (RFQ) into an intake form, and the `quote-build` skill consumes that form.

**What defines the form's shape?**
The contract file `shared/contracts/intake-form.md` does, and the form takes exactly the shape that `quote-build` consumes.

**What does it hold for the inquiry as a whole?**
It records the customer and contact, the RFQ reference, the dates received and due, and the commercial terms as stated: payment, freight, packaging and liability.

**What does it hold for each line?**
- Identity: part and description, and revision.
- Volume and timing: quantities with their breaks, delivery date, and estimated annual usage for a repeat part.
- Requirements: material, finish, certifications, and key specs and tolerances, each with its reading basis (how it was read).
- Geometry: the line's geometry inputs and geometry path.

**Is a summary enough for the estimator?**
No. A summary saying "line 1 is C2" is not the form. The form itself is printed after the summary as a field table with the columns field, value, source and reading basis, and not as a YAML block. It shows actual field names such as `geometry_path: C2`, with `reading_basis` and `source_ref` on every tolerance. The skill's reason is that `quote-build` and the estimator check the fields, and an unprinted field goes unchecked.

**What comes before costing?**
The estimator confirms the bid/no-bid recommendation, which is the second approval gate of the workflow that the skill calls Chain 1. The gate follows the customer questions, since a sound call often needs them already in flight, and it stands ahead of every costing step.

**Does a `no_bid` block the quote?**
It does not if the estimator says to proceed. `quote-build` then goes ahead, because `no_bid` is a recommendation and not a verdict.